A backend developer named Tomás keeps his team's repository on a remote build server and works on it through an SSH session in the Claude Code Desktop app. He begins a new task, and an error card appears in the session: `Couldn't create a worktree on <host>`, with his server's name in place of `<host>`. His first impulse is to log in to the server in a separate terminal and guess at what went wrong.

The Desktop app gives him a shorter route. The error card has details, and those details are the place to look for the cause. After Tomás has read them, he retries in either of two ways: he selects **Try again** on the card, or he sends a message in the session.